If a member of a Claude Design project moves from one role to another, say from viewer to editor, the Claude Compliance API feed at `GET /v1/compliance/activities` can show both sides. The new role ("viewer", "commenter", or "editor") is in `role`, and the earlier one is in the optional `previous_role`. The object is `DesignProjectMemberRoleUpdated`, excerpted here:

```json
{
  "type": "design_project_member_role_updated",
  "previous_role": "viewer",
  "role": "editor"
}
```